# Decision guide: retry, restart, or stop in Claude Platform OAuth

A failure in Claude Platform OAuth (beta) calls for different recovery depending on where in the flow it happened.

**Did the person land on an error page at `auth.claude.com`, with no redirect?** An expired or already used `request_uri`, the value returned by a pushed authorization request (PAR), has this effect. Send a new PAR and start over.

**Did the callback carry an error?** For `server_error`, `auth.claude.com` failed to process the request, so invite the person to try again. For `access_denied`, the person either declined or can't approve the request.

**Did the code exchange return `invalid_grant`?** Find the cause first. An expired code, a reused code, and one consumed by a `redirect_uri` or `code_verifier` mismatch can't be exchanged again. Other causes are an approver who has signed out and a customer who approved the same scopes again while their connection has a refresh token. Refreshes can produce this error as well.

**Did a PAR or token response lack a string `error`?** Take the first rule that applies:

1. The request was a refresh: use the refresh-failure procedure, whatever the status.
2. `501`: stop, because Anthropic has turned the endpoint off.
3. `429` or `5xx`: retry with backoff, pausing no less than any `retry-after` header asks. Issue the retry from your own code, as your HTTP client's automatic retries might not run.
4. Anything else: treat the request as faulty.

**Did a revocation return `503`?** Retry. A `connection_id` request has no deadline, while a `user_profile_id` request should be repeated within a day. A later retry ends active connections but leaves remnants, such as OAuth tokens, of connections that the failed call ended. Send each stored `connection_id` to revoke those.